A sports-statistics site wraps its agent in a watchdog that restarts the session whenever a data fetch hasn't begun within seconds. It fires often on busy match days.

Much of that lag is normal scheduling in Claude Managed Agents with async tools (beta, header `managed-agents-2026-04-01`), where the agent's scripts make tool calls. The server may hold a call back while other calls are running or waiting on you. It may also hold one while the agent is responding, listing the thread's scripts, or ending one. When a lot of output sits unread by the agent, the server can pause scripts as well.

A rate limit on your organization's sessions produces a fuller stall: the server retries the script's call later, and the thread does no other work before that retry. The watchdog should not read a late start as a failure.